A logistics software company reaches Claude through several clouds and is writing one price calculator for all of them. The first draft adds 10 percent wherever inference is limited to the United States and treats every platform alike.

The calculator needs a branch per platform. Anthropic's data residency pricing sets a 1.1x multiplier for US-only inference on Claude 4.6 and later models, requested with `inference_geo: "us"`. That multiplier applies on:

- the first-party Claude API
- Claude Platform on AWS
- Claude Models on Google Cloud (Anthropic managed)

Two partner-operated platforms have independent regional pricing instead: Claude Models on Google Cloud (Google managed) and Amazon Bedrock. For these, the calculator should take figures from the provider's own price list. Similar names matter here. Claude Platform on AWS uses the 1.1x multiplier while Amazon Bedrock has its own pricing, and the two Google Cloud offerings differ in the same way.